Some agents used in a Managed Agents multiagent session (beta, Claude API) are never saved; they are defined while the agent spawns a session thread or within a workflow run's plan. Those are inline agents, and `inline_agents` says whether they are allowed. Other agents are saved ones, and the session object shows each complete definition: identity (`id`, `name`, `description`, `version`), `execution_identity`, `model`, `system` prompt, `skills`, `tools` and `mcp_servers`. These are the predefined agents, returned in the `predefined_agents` array.